The value `2026-10-21` appears in a header of the example request for Update User, the Claude API endpoint that changes a member's organization role through `POST /v1/organizations/users/{user_id}`. It is sent alongside the `Content-Type` and `Authorization` headers. The header that carries it takes a string, is optional for this endpoint, and is named `anthropic-version`, so the full header line reads `anthropic-version: 2026-10-21`.